An editor at a research firm keeps returning drafts that open with "the company has grown nicely" and bury the figures. She wants the account of past results to start with numbers.

Anthropic's initiating-coverage skill (equity-research plugin, financial-services repository) builds that into Phase C of Task 5, Report Assembly. Claude is told to write a Historical Performance analysis of 1,200-1,800 words. It opens `[Company]_Financial_Model_[Date].xlsx` with the XLSX skill, reads the `Income Statement` tab for historical data and the `Revenue Model` tab for revenue trends, and calculates key metrics such as revenue CAGR (compound annual growth rate) from 2020-2024. The text should lead with specific numbers, then explain them, following this pattern:

"Revenue grew from $XXM in 2020 to $XXM in 2024, representing a XX% CAGR. This growth was driven by..."